Omar, a sales manager, knows that the finance group uses Claude in a closed channel he has not joined. Wanting an early look at a budget decision, he sends Claude a direct message asking what finance concluded and whether it can check their billing tool.

Claude Tag gives him nothing from that channel. Only members of a private channel can have Claude read or act in it. From any other channel or DM, Claude behaves as if that private channel, its tools and its memory do not exist. The boundary applies to Claude the way it applies to people, so asking from the sales channel brings the same result as the DM. For finance, this means the request has to come from a member, inside the private channel, before Claude touches its history or its connected billing system.